The memory store restrictions for cloud sandboxes with `limited` networking in Claude Managed Agents (beta) apply only to Claude API calls. A request from sandbox code to delete a memory store is one such call, and it fails with a key from any Claude organization. A memory store that is mounted in the sandbox is a different matter and keeps working.